To have Claude remember what a user said earlier in a chat, an app follows four habits. It keeps a separate list of messages for each conversation. It adds every message to that list. It passes the complete list to Claude alongside each new message. It never alters what the list already holds. Together these habits make up the way multi-turn conversations work on the Claude API, which has no memory of past messages and relies on the app's saved list.